**Mythos and compaction on Claude Platform on AWS**

*Compaction on Claude Platform on AWS: both APIs? And does Mythos work, as it does on the Claude API?*

Both APIs are covered, but Mythos is not listed. Threshold compaction, which replaces older context with a summary, is in beta on Claude Platform on AWS for the Messages API and for Managed Agents. Both support:

- Claude Fable 5.2, 5.1 and 5
- Claude Opus 5.6, 5.5, 5, 4.8, 4.7 and 4.6
- Claude Sonnet 5.6, 5.5, 5 and 4.6
- Claude Haiku 5.5

Managed Agents adds Claude Haiku 4.5. No Claude Mythos model appears for this feature on the platform, under either API. Messages API requests opt in with a `compact_20260112` edit, while Managed Agents sessions always compact.